**I found a Privacy Center article called "Does Claude use my location?" I run Claude Code through my Max account. Does it apply to me, or only to the chat app?**

It applies to you. Anthropic's Privacy Center article with that title is written for the consumer products, such as Claude Free, Pro and Max, and it also covers Claude Code when the account using it is on one of those plans. Your Max account puts your Claude Code sessions within its scope. If you later use a commercial product such as Claude for Work or the Anthropic API, don't rely on that article, because Anthropic documents those products separately.